**Q: I'm building an app on the Claude API and I use Claude Code in my terminal all day. Is there some plugin I should hunt down so it can look things up in the API docs while I work?**

You may already have one. Claude Code 2.1.349 (December 16, 2026) added a built-in plugin named Claude Platform, which searches the Claude API docs as you build. The release made it available on the Pro, Max and Ultra plans, in interactive terminal sessions. If you are on one of those plans and work interactively in the terminal, check your version with `claude --version`. Anyone who doesn't want the plugin can turn it off in `/plugin`.